**Recording token counts between effort levels in Claude Code**

Token totals for low, default and max effort have to be collected one session at a time, because Claude Code reports usage only for the session that is open. Wait until Claude returns the finished work, read that session's token total, and note it before leaving. Each level then needs a brand-new session, so the current one must be closed first. The reading comes from `/usage`, and the command that ends the session ahead of the next launch is `/exit`.